Activity recorded while members had Chat and Cowork unified turned on has its own objects in the Claude platform's organization Analytics API. Chat activity from that setting is described by `AnalyticsChatCoworkUnifiedChatMetrics`, and Cowork session activity by `AnalyticsChatCoworkUnifiedSessionsMetrics`. For a single user's day in Chat and Cowork unified, chat activity appears under `chat` and Cowork session activity under `sessions`, both inside the object called `AnalyticsChatCoworkUnifiedMetrics`.